The data foundations layer of Anthropic's agentic analytics stack, which covers warehouse data models, transforms, tests, tables and their metadata, is aimed primarily at ambiguity. Anthropic's June 3, 2026 article "How Anthropic enables self-service data analytics with Claude" illustrates this with revenue: if it resolves to one governed dataset instead of forty plausible candidates, the problem largely disappears before the agent ever has to search. The layer also holds the first staleness defense, because the repo that defines the canonical models is the natural place to enforce that they stay current.